**Claude for Government accounts and personal Claude accounts**

A Claude for Government account cannot sign in to `claude.ai`, and the reverse also holds: a personal Claude account cannot sign in to Claude for Government. Each kind of account is refused by the other service. For an agency reviewing network access, the consequence is that the two have no shared sign-in surface that needs restricting.